**How is Claude Code's Artifact tool supposed to read a file that was uploaded to an artifact? Some attempts fail.**

The form of the reference matters. Claude Code 2.1.327 (November 17, 2026) improved the Artifact tool so that it can read an uploaded file by the address that the artifact's page shows. That did not make every form valid: other forms still fail, and most of those failures come with a message that says to read uploads one per call, by id. When a read fails, use the address displayed on the artifact's page, or follow the message and read a single upload in each call using its id.